**Reader question: can our product offer Access Transparency?**

*"Our writing app passes our users' prompts to the Claude API. Can we ask Anthropic to switch on Access Transparency, do we need our own encryption key for it, and would it limit what Anthropic staff can see?"*

Access Transparency gives eligible organizations an audit record, delivered through the Compliance API Activity Feed, of human access to their covered content by Anthropic personnel. Your three questions have separate answers.

**Asking for it.** An app that serves Claude to its own end users is a platform deployment, and platform deployments cannot get Access Transparency on request. Attaching a customer-managed key can turn it on. If your platform offers Enterprise Frontier Safeguards to its customers, Anthropic's separate guidance on when and where Access Transparency turns on applies to you instead.

**The key.** Customer-managed encryption keys (CMEK) are not a general requirement of the feature. An organization can have Access Transparency with no CMEK at all. The link runs the other way: attaching a key is one thing that can activate it, which matters to a platform because the request route is closed.

**Limits on Anthropic staff.** It imposes none, and it lifts none. The feature records access. Why Anthropic personnel may access content is settled by your agreement with Anthropic and the Usage Policies, and those purposes are identical whether the feature is enabled or not.

Your next step is a talk with your Anthropic account representative about your use case. The representative is also who to ask whether your organization has Access Transparency enabled already, and who takes requests from organizations able to make one.